**We want to label Claude Tag Bundles in our Terraform setup by their description, since every Bundle has one. Safe assumption?**

That assumption doesn't hold. In the `anthropic_beta_claude_tag_bundles` data source of the Anthropic Terraform provider (public beta), `description` says what the Bundle is for, and it is null when the Bundle has none. A label built on it would be missing for those Bundles.

The attribute that you can count on for a name is `display_name`, which is the Bundle's name and is always set. If you need the identifier, use `id`, which starts with `capp_`. All three are read-only String attributes on each entry of the data source's `items` list.